**Support reply: setting Google Cloud data controls with the Claude Admin API**

> We use Claude Models on Google Cloud (Google managed). The project-level `data_controls` call returned a 403, and I don't know which scope the per-profile call wants. Our shell has both an access token and an API key set.

Hello,

Both calls are *sensitive actions*, the requests in a Claude Console organization that by default need an access token. They set encryption keys or buckets, but they differ in path and in scope.

| Applies to | Request | Token scope |
| --- | --- | --- |
| A project | `POST /v1/organizations/providers/google/projects/{project_number}/data_controls` | `org:admin` |
| One user profile | `POST /v1/user_profiles/{user_profile_id}/providers/google/data_controls` | `user:developer` or `workspace:developer` |

The second row is unusual. Every other sensitive action sits under `https://api.anthropic.com/v1/organizations`, so a helper that always adds that prefix will build the wrong URL for the user profile request.

As for the 403, look at `error.details.error_code`. If it reads `api_key_sensitive_actions_disabled`, your environment explains it: with a token and `ANTHROPIC_API_KEY` both present, the SDK and the `ant` CLI send the key. Run this before retrying:

```bash
unset ANTHROPIC_API_KEY
```

If your setup goes on to external keys or External Storage, those requests also change where data is stored or how it's protected, and they need the `org:admin` token by default. Under `/v1/organizations` they are `POST /external_keys`, `POST /external_keys/{external_key_id}`, `POST /external_storage`, `POST /external_storage/{external_storage_id}` and `POST /external_storage/{external_storage_id}/activate`.